`PluginMarketplaceSource` is a type defined for the Plugin Marketplaces endpoints of the Claude API, which sit under `/v1/organizations/plugin_marketplaces`. It goes by the name Plugin Marketplace Source and takes one of five string values, all written in lowercase:

```
"directory"
"github"
"gitlab"
"manual"
"public_git"
```